The rate limit on the Get Plugin endpoint of the Claude Plugins API (`GET /v1/organizations/plugins/{plugin_id}`) is 300 requests per minute. It is counted for the organization the key was created in, or for the parent organization if the key has no organization of its own. The allowance is not reserved for Get Plugin: all Plugins API `GET` requests and validation requests share it. The Plugins API is limited to Claude Enterprise organizations without HIPAA readiness enabled.